**"No Inspectable Applications" in Safari**

*"No Inspectable Applications"* is the message that Safari's Develop menu can show while you debug the Claude Office add-in on macOS. The debug command of Anthropic's `claude-for-msft-365-install` plugin gives it two causes. Either gate 3 is missing, meaning **Terminal** is not toggled on under System Settings → Privacy & Security → Developer Tools, or the Office app wasn't fully quit before the `defaults write` that enables `OfficeWebAddinDeveloperExtras`. For the second cause, run this and then relaunch:

```bash
pkill -f "Microsoft Excel"
```